One extra beta header on the summarizing request spares a developer from restating tool additions and removals afterward. With it, Claude API on-demand compaction (beta `compact-2026-09-04`) writes the net result of those changes into the `compaction` block's `tool_changes` field, and no tool change is re-declared. The header has to accompany the block on every later request, and the block must not be edited. If the field is absent, re-declaring is required, because nothing carries over. The header is `inline-tools-2026-09-15`.